Months ago, a robotics team hooked a repository service into its firmware-issue agent "just in case," and it now wonders whether that hookup earns its cost. The agent runs on Claude Sonnet 5 with the server attached through the MCP connector, which gives the model an MCP server's tools. The option to try is deferring that server's toolset instead of loading it.

Anthropic tested this on August 19, 2026, with a public GitHub MCP server on Claude Sonnet 5, three runs per arm. Deferred runs cost $0.56 against $0.70 loaded, 20% less, and both arms answered 17, 16 and 16 of 20 triage issues correctly. The requests included no tool search tool. Loaded runs each called `issue_read` 3 or 4 times, while deferred runs called none of the server's tools. The team should check that its agent still does well without those calls.